**We already operate a worker fleet. Can a managed agent use it?**

*Our build tooling lives on workers that we run. I'd like Claude Managed Agents to execute its tool calls there instead of in Anthropic's container. Which knob is that?*

Choose an environment of type `self_hosted`. The environment config is the part of Claude Managed Agents that determines where tools execute. Normally Anthropic provisions a sandboxed container for each session (each run of the agent), and the tools execute in it. With `self_hosted`, they execute on your own worker.

The choice is made on the environment, not in the agent config that holds tools, skills, model and system prompt. Anthropic continues to run the agent loop, so what moves to your worker is tool execution.